Structured outputs, the Claude Platform feature that makes a response follow a JSON schema sent with the request, has qualified eligibility for zero data retention (ZDR). Prompts are not stored, and Claude's outputs are not stored either. The JSON schema is the only thing cached, and it is kept for up to 24 hours since its last use. Restrictions apply to Covered Models.